**Q: If I set up privacy-legal as a non-lawyer, it stops and checks with me before anything with legal consequences, right? Which steps?**

Right. The `cold-start-interview` skill of the privacy-legal plugin, published in Anthropic's claude-for-legal repository, has Claude explain to non-lawyer users that the plugin will pause before steps that have legal consequences. Four are named: sending a DSAR (data subject access request) response, signing a DPA (data processing agreement), submitting a DPIA (data protection impact assessment) to a regulator, and giving breach notification. At that pause the plugin asks whether you have reviewed the matter with an attorney, and it puts together a short brief so that the conversation with the attorney is fast.